**Checking lead and campaign state with Claude Tag**

Claude Tag answers questions in Slack about lead and campaign state by reading CRM records through a go-to-market connection such as HubSpot or Salesforce. A lead is a prospect record created when someone responds to a campaign. One prompt finds unowned leads:

```text
@Claude which leads from last month's webinar campaign still have no owner, and how long has each been waiting?
```

The waiting time shows which lead to chase first. Claude can also report which of a campaign's leads stalled before reaching a queue, and at what stage.